**Q: Somebody warned me that Azure-hosted Foundry is missing lots of models for conversation summarizing. I only use Claude Haiku 5.5. Am I affected?**

You're fine. Microsoft Foundry (hosted on Azure) does list fewer models for on-demand compaction than the Anthropic-hosted offering, seven against 17, but Claude Haiku 5.5 is one of the seven. On-demand compaction is the beta feature in which a Messages API request carrying the `compaction` parameter returns a summary block that takes the place of earlier messages. Claude Haiku 5.5 can also use it on Microsoft Foundry (hosted on Anthropic) and on Claude Models on Google Cloud, both Anthropic managed and Google managed. In each case, include the `compact-2026-09-04` beta header on the compaction request and on later requests that carry the block.